An `[Image #N]` chip in a Claude Code prompt marks a clipboard image that was pasted at the cursor, so the prompt can refer to it by position. The paste key depends on the environment: `Cmd+V` in iTerm2, `Alt+V` on Windows and WSL, or `Ctrl+V`. A WSL user whose terminal captures `Ctrl+V` for itself can switch to `Alt+V`, since both keys are bound there.